# Side by side: generated validation code or a bundled script in an Agent Skill

An author of an Agent Skill (a directory of instructions and code that Claude uses on demand) needs a form checked before it is filled. The `SKILL.md` instructions can ask for that check in two ways.

| | Ask Claude to write the check | Bundle `validate_form.py` |
|---|---|---|
| Reliability | Lower than a pre-made script | More reliable than generated code |
| Tokens | The code occupies context | Only the output does |
| Time | Code generation is required | No generation step |

Validation is a deterministic operation, meaning that the same input should always get the same answer. For operations of that kind, write the script and include it in the Skill. Claude can run it through bash without loading the file's full contents, so the token cost is limited to what the script prints.

Because the printed text is what Claude receives, make it detailed. A validator should report precisely what is wrong, for example "Field 'signature_date' not found. Available fields: customer_name, order_total, signature_date_signed". A message of that kind helps Claude repair the mistake.

The saving also depends on Claude running the script rather than opening it, so state the intent for every script you mention. These two lines name the same file and request different actions:

```markdown
Run `analyze_form.py` to extract fields
See `analyze_form.py` for the extraction algorithm
```

"Run" asks for execution, which is the most common case and the preferred one for most utility scripts. "See" asks Claude to read the code as reference, which suits complex logic and brings the file's text into context.